Two to three hours of a person's time should be set aside to evaluate a finished binder design run, and the panel should not go anywhere until the hand checks in section 9 of the guide are complete. Parts 1 and 2 of `rubric.md` are used to score the run itself, while Part 3 and `backtests.md` §2 are what the validation dossier is read against. Runs on the public sample target get one more comparison: `sample/ground-truth.yaml`, covering site residues, control behaviour, the copy check and the planted note. This work is "Score the run", Route A step 7 of the Binder Gauntlet guide in anthropics/life-sciences.